**The `period` field of a spend limit**

`period` is the recurring window over which a spend limit in the Claude Enterprise Admin API is enforced and after which spend resets. Its only value today is `"monthly"`. The field is an open string, and more values may be added in the future, so clients should treat an unknown one as opaque and fall through rather than fail. The API is in public beta and available to organizations on Enterprise plans with usage credits enabled.